**Q: My MCP tool returns `isError: true`. Since it errored, I mark the wrapping task as `failed`, correct?**

No, that task should still reach `completed`. SEP-1686, the Tasks proposal for the Model Context Protocol (created 2025-10-20), makes an exception for requests that have their own error semantics, and `tools/call` with `isError: true` is its example. The error information travels in the result structure of the original request type, which for a `tools/call` task is `CallToolResult`.

On the client side, this means `completed` doesn't guarantee the tool succeeded. Fetch the result with `tasks/result` and inspect `isError` there.

The rule comes from the experimental tasks design recorded for the `2025-11-25` specification. The draft specification moves tasks into the `io.modelcontextprotocol/tasks` extension (SEP-2663).